A record collector's app asks Claude whether an album is already on the user's shelf and what pressings exist. Claude calls the app's own collection lookup and `web_search` together. The developer expects search results in the response and finds a `server_tool_use` block with no result block after it.

Nothing has failed. On the Claude API, `web_search` is a server tool that Anthropic runs, while the collection lookup is a client tool that the app runs. When one group of parallel tool calls contains both kinds, control goes back to the application before the server tool runs, and the response has `stop_reason: "tool_use"`. The app should execute its lookup and send the `tool_result` for that client call in the next request. The API then runs the pending search. The app never constructs a `tool_result` for the server tool.